# The Portfolio Rebalance Review Skill: An Overview

Claude for Financial Advisors is an Anthropic plugin of ready-to-run workflows for Claude Cowork. Its skills draw live data from the tools a firm already uses, reached through third-party connectors. Anthropic describes the plugin as a reference implementation that is not actively maintained and is provided AS IS, without warranty.

One of its skills, `portfolio-rebalance-review`, takes a client or household portfolio through a fixed sequence: performance, drift, analytics, model mapping, rebalance prep, and finally a rebalance rationale memo. A comparison of current against proposed positioning is added when the advisor asks for one.

Two kinds of system supply the data. Performance comes from the connected portfolio platform, which may be Orion Connect, Addepar or Envestnet/Tamarac. Holdings and tax lots come from the custodian, Schwab. From these the skill measures allocation drift, meaning the gap between the actual allocation and the targets in the IPS (investment policy statement) or model portfolio. It then maps the portfolio to a model, prepares a rebalance with tax-aware opportunities for the advisor to consider, and writes the memo for the compliance file.

The skill is triggered by any of these phrases:

- "portfolio review"
- "/portfolio-rebalance-review"
- "drift analysis"
- "rebalance [client]"
- "how is [client]'s portfolio positioned"
- "rebalance rationale"
- "map [client] to a model"

Meeting preparation lies outside its scope. An advisor who wants an agenda, talking points or a summary of what has changed since the last meeting is looking for the prep doc that the plugin's `/pre-meeting` skill builds. In that case the review skill tells Claude to answer the portfolio part of the request and to offer `/pre-meeting` for the meeting, keeping agendas and talking points out of the review.